A network administrator reviewing a new deployment finds that its containers can call any address on the internet, and that they share the host's network stack, so they can reach services listening on the host's loopback address. The containers belong to a Claude Code self-hosted environment, a public beta on Team and Enterprise plans whose runners execute arbitrary, model-directed code inside the organization's network.

Two changes apply. The first is default-deny network egress, where outbound traffic is blocked unless explicitly allowed. He should restrict outbound traffic from runner and session containers at the organization's own network boundary, on every environment. The second is network isolation: each runner container gets its own network namespace, so it doesn't share the loopback address of the host or of other containers.